**Q: Can I try Claude without paying anything?**

Yes. Claude, Anthropic's AI assistant, has a plan called Free, and it requires no payment. The condition is that the Free plan offers limited use, in Anthropic's wording on claude.com, so it does not give unrestricted access. Free is one of six Claude pricing plans, alongside Pro, Max, Ultra, Team, and Enterprise. Someone who wants to see what Claude does before spending money can start on Free within that limited allowance. Anthropic also notes that prices and plans are subject to change at its discretion.